**I've connected a GitHub MCP server to Claude Code and I'm happy for it to open pull requests, just not against our repos whose names begin with `acme-private`. What would that rule look like?**

Assuming you named the server `github`, put this in a Claude Code settings file:

```json
{
  "permissions": {
    "deny": ["mcp__github__create_pull_request(repo:acme-private*)"]
  }
}
```

The rule reads as server `github`, tool `create_pull_request`, parameter `repo`. The trailing `*` is a wildcard, so the rule blocks any call to that tool whose `repo` value starts with `acme-private`. The first segment after `mcp__` is the server name you chose, so adjust it if yours differs. You need Claude Code v2.1.352 or later for MCP parameter rules in settings files.